**Decision guide: which Claude for M365 add-in matches the task?**

Claude for M365 puts Claude inside four Microsoft 365 apps through add-ins. The kind of content you are working on points to the right one.

| What you need | Add-in | What it does |
|---|---|---|
| Change a spreadsheet | Claude for Excel | Reads and writes cells, formulas, formatting, pivot tables, and charts |
| Build or revise a deck | Claude for PowerPoint | Reads, edits, and generates slides using your existing templates |
| Write or review a document | Claude for Word | Drafts, redlines, and reviews, with tracked changes and comment-driven editing |
| Get through email | Claude for Outlook | Triages the inbox, drafts replies in your voice, summarizes threads, and finds meeting times |

Two checks come before the choice.

First, confirm that the file lives in a Microsoft app. Claude for M365 covers Excel, PowerPoint, Word, and Outlook. Using Claude in Google Docs, Google Sheets, or Google Slides is handled separately, in the support article "Use Claude in Google Docs, Sheets, and Slides".

Second, if the answer is Outlook, there is an admin prerequisite. A one-time Microsoft Graph consent has to be completed by an admin before Claude for Outlook is deployed.

Some examples of the match: a request for a new pivot table or a corrected formula goes to Claude for Excel. New slides that should follow a template the team already has go to Claude for PowerPoint. A draft that needs a redline goes to Claude for Word. A long email thread that needs a summary, or a meeting that needs a time, goes to Claude for Outlook.